**Just finished the Workload Identity Federation setup for Claude on Compute Engine. What's a good first sanity check?**

Compare the Google identity token's claims with your federation rule. Run this from inside the workload to fetch the token from the metadata server and decode its payload:

```bash
curl -sS -H "Metadata-Flavor: Google" \
  "http://metadata.google.internal/computeMetadata/v1/instance/service-accounts/default/identity?audience=https://api.anthropic.com&format=full" \
 | jq -rR 'split(".")[1] | gsub("-";"+") | gsub("_";"/") | @base64d | fromjson'
```

Confirm three values in the output. The `iss` claim should be `https://accounts.google.com`, `aud` should be `https://api.anthropic.com`, and `email` should match the address in your rule. The `format=full` parameter is what makes the token carry `email`. Once those agree, run the exchange at `POST /v1/oauth/token` to get a Claude API access token.